**Filling forms, switching tabs, and tracking downloads with Claude**

Imagine an application that runs its own browser and wants Claude to complete a form, move between tabs, and report a download. A whole desktop is not needed; the work fits inside a viewport. A toolset released on August 19, 2026, matched this by reading a page's elements, forms, tabs, and accessibility tree, adding element references, and keeping screenshot-and-click control. File upload was included only for those who opt in. This client toolset is the browser use tool, `browser_toolset_20260801`.